The type `CitationContentBlockLocation` belongs to custom content documents in the Claude API C# SDK. It is one of the values that a `TextCitation` union from `TextBlock.Citations` can hold. `CitedText` gives the passage being cited, and `StartBlockIndex` with `EndBlockIndex` gives its position as a range of blocks.

```csharp
switch (citation.Value)
{
    case CitationContentBlockLocation b:   // custom content documents
        Console.WriteLine($"{b.CitedText} (blocks {b.StartBlockIndex}-{b.EndBlockIndex})");
        break;
}
```